`$(go env GOPATH)/bin` is the directory where `go install` places the `ant` binary when the Claude API's command-line tool is built from source. The build requires Go 1.26.11 or later. The first line below installs the tool, and the second adds the directory to `PATH`, which is needed only if it isn't there already.

```bash
go install github.com/anthropics/anthropic-cli/v2/cmd/ant@latest
export PATH="$PATH:$(go env GOPATH)/bin"
```